An organization that deploys both Claude Code managed settings and tool permission locks for plugin MCP servers in Claude Desktop on 3P may find that the locks it wrote in `orgPluginSettings` are not the ones taking effect. In most cases the Claude Code managed settings take precedence over that list. That precedence is the usual result when one setting is absent, and the setting in question is `parentSettingsBehavior: merge`.